**I have a remote MCP server that isn't in Claude's directory yet. Can I turn on "Continue with Claude" for it today, and is the feature generally available?**

Not yet, on both counts. The option to offer Claude as a sign-in method for a connector is in beta. It is meant for developers whose remote connector has a Verified listing in the Connectors Directory, so an unlisted server needs to be submitted and listed first.

Once your connector has a Verified listing, you configure the sign-in option by setting up an OAuth app in the Claude Console. If you only want people to sign in with Claude in your own app or website, that is a separate case from the connector setup.